**"IT says it's installed, but I can't find it"**

Grace, an accountant, was told this morning that Claude Desktop on 3P can now reach the company's expense system. She has never signed in to it from the app, and she can't see where it went.

The expense connector is a remote managed MCP server, which her administrator deployed to her device. A remote server that has never connected, for example because it still needs a sign-in, can be listed on the **Plugins** page under **From your organization**. Grace should look there first. If the server isn't in that list, the next place to check is **Plugins > Your plugins > Show all**. Administrators use the same two locations when they verify a new deployment in Claude Desktop on 3P.